**Pull request description: SDK upgrade and webhook handling for memory stores**

**Summary.** This change upgrades our TypeScript service to SDK 0.110.0, fixes its explicit beta header on Claude Managed Agents memory store calls, and removes the loop that polled for memory store and environment status.

**Why the upgrade touches headers.** As of July 2, 2026, TypeScript 0.110.0 sent `agent-memory-2026-07-22` on all memory store calls in place of `managed-agents-2026-04-01`. Our wrapper set `betas` by hand, and a memory store request that carries both values returns a `400` error. The diff therefore substitutes the value and adds nothing:

```diff
- betas: ["managed-agents-2026-04-01"]
+ betas: ["agent-memory-2026-07-22"]
```

The edit is limited to memory store calls, since those are the endpoints where the replacement was announced.

**Other services.** Owners who pass `betas` explicitly on memory store calls need the same swap. The versions that made this switch in other languages were:

- Python 0.116.0
- Go 1.56.0
- Java 2.48.0
- Ruby 1.55.0
- PHP 0.36.0
- C# 12.35.0
- CLI 1.16.0

**Why the polling loop is deleted.** On July 22, 2026, Claude Managed Agents webhooks were extended to cover the lifecycle of memory stores, with three `memory_store.*` event types, and of environments, with four `environment.*` event types. A webhook delivers an event to our endpoint when the change happens, so the service now reacts to those events.

**For reviewers.** Please check that no memory store call can still end up with two beta values, for example through a shared default list.